**Where does my custom tool's code run?**

*I assumed that defining a custom tool in Claude Managed Agents means Anthropic executes my function in the sandbox. And can I register MCP tools the same way?*

Both assumptions need adjusting. A custom, user-defined tool is run by your application, separately from Claude. Claude emits a structured request, your code performs the operation, and you return the result to the session. Claude uses that result to continue the task. The definition itself, an entry with `"type": "custom"`, carries a `name`, a `description` and an `input_schema`.

Tools hosted on an MCP server take a different route: give them to the agent through the MCP connector instead of declaring them as custom tools. All of this is part of the Claude Managed Agents beta (header `managed-agents-2026-04-01`).